CiteLLM, the Claude marketplace connector that cites the page and passage behind answers about PDFs, also covers figures that are calculated. According to CiteLLM's listing, a calculated figure shows its formula, and each input to that formula is highlighted. The user sees the result along with the formula that produced it and the inputs it used.